`sudo mkdir -p /mnt/memory` works on the Linux servers of a bike-repair booking service, yet it fails on the owner's iMac, where she wants her scheduling agent to keep notes on regular customers between sessions.

Those notes are a job for memory stores in Claude Managed Agents (beta on the Claude API). In a self-hosted environment, the worker, which is the process she runs on her own machine, places each store under `/mnt/memory`. The macOS root volume is read-only, so `mkdir` can't create `/mnt` there.

The data volume is writable, so the real directory goes there, at `/System/Volumes/Data/mnt/memory`. A line in `/etc/synthetic.conf` then makes macOS create `/mnt` as a symbolic link to `/System/Volumes/Data/mnt`. She needs administrator rights for these steps.

```bash
sudo mkdir -p /System/Volumes/Data/mnt/memory && sudo chown "$USER" /System/Volumes/Data/mnt/memory
printf 'mnt\tSystem/Volumes/Data/mnt\n' | sudo tee -a /etc/synthetic.conf
```

The second command appends a line on every run, so she runs it once, after inspecting the file with `cat -et /etc/synthetic.conf`.